**`vN/change.md` has two possible authors**

`vN/change.md` documents a round's change when a Claude-powered app is hill-climbed against a fixed eval. Usually its text is the rationale returned by the analyzer subagent, which reads train transcripts and cites the specific traces behind its proposal. The outer session writes the file itself, with no analyzer spawned, in two situations: the user named a specific fix, or the previous round's result points straight at one.